Connecting an MCP server in Claude Managed Agents involves two separate objects. The agent, a persistent object that holds the model and tools, declares the server by name and URL and carries no authentication for it. The session, which runs against an existing agent, attaches one or more vaults, and those vaults store the credentials for the declared MCP server URLs. In the Go SDK, where Managed Agents calls sit under `client.Beta`, the declaration is the agent's `MCPServers` field and the attachment is the session's `VaultIDs` field.